The 1M token context window left beta for Claude Opus 4.6 and Claude Sonnet 4.6 on March 13, 2026. For these two models it is offered at standard pricing. Claude API requests over 200k tokens work automatically, and no beta header is required. On that date the 1M window remained in beta for Claude Sonnet 4.5 and Claude Sonnet 4.